**Tenants who answer the next morning**

A property-management service uses Claude to handle maintenance conversations by text message. Tenants either answer at once or disappear for hours. The developer assumes slow humans call for the longest storage available.

Claude's prompt cache, which discounts the repeated prefix of a request, lasts 5 minutes by default or 1 hour at a higher write price (2x input versus 1.25x). A gap beyond an hour expires both. The next request must write the prefix again, and the 1-hour setting does so at its higher rate.

To decide, she takes only the pauses longer than 5 minutes and counts how many also exceed an hour. At about 60% or more, the 5-minute default is the right choice on any Claude model. If 14 of 20 such pauses run overnight, that is 70%, and she keeps the default.